**Writing an approval function for a desktop driver**

To approve or refuse Claude's calls in the SDK computer toolset (beta), write a function returning a boolean and hand it over when constructing the driver: `new MyDesktop(display, { confirm })` in TypeScript, `MyDesktop(display, confirm=confirm)` in Python. `MyDesktop` and `display` stand for your driver class and desktop handle. The function learns which tool was called from `member` and gets its arguments from `input`. Both live on a `BetaComputerConfirmContext`, found in `anthropic.tools.computer` for Python. The TypeScript version uses your own `askUser`:

```typescript
import type { BetaComputerConfirmContext } from "@anthropic-ai/sdk/helpers/beta/toolsets";

async function confirm(ctx: BetaComputerConfirmContext): Promise<boolean> {
  return askUser(`Allow the "${ctx.member}" tool?`);
}

const desktop = new MyDesktop(display, { confirm });
```